Deletion by you is what ends the storage of a session transcript, because Claude Managed Agents (beta) treats sessions as stateful resources. A team reviewing which Claude Platform features qualify for zero data retention (ZDR) should mark this one as ineligible. There is one case where that does not apply: self-hosted Managed Agents, the arrangement in which you run the entire service yourself, under Legacy ZDR.